**An exported helper changed after a minor update**

*So I found a handy exported symbol deep in the Anthropic Go SDK, not documented anywhere, and used it. After a minor update my build failed. It's capitalized, so it's public API. Isn't this a versioning bug?*

It falls within the SDK's versioning policy. Being exported makes a symbol technically public, but that doesn't mean it's intended for outside use. The Anthropic Go SDK generally follows SemVer, with a stated exception: backward-incompatible changes to library internals that are technically public but not intended or documented for external use may ship as minor versions. Go code that depends on such internals can break on a minor release, as yours did. Replacing the symbol with something from the SDK's documented surface takes your code out of that exception.